A bike-share company has a native app, and its developer Idris wants the company's connector to jump from a Claude conversation straight into that app. He is filling out a Claude Connectors Directory submission and isn't sure how to declare a destination that isn't a website.

The allowed link URIs list, which declares the targets a connector opens through the `ui/open-link` capability, accepts a custom URI scheme as an entry. It is meant for deep links into a native app the submitter owns and is written like this:

```
myapp:
```

Only the scheme is matched, so Idris doesn't list individual screens. Two limits apply. Claude Desktop doesn't open these links, so he shouldn't count on the jump working there. The scheme must also belong to an app his organization publishes, or the entry is removed during review.